**Telling Claude Platform on AWS which workspace a batch uses**

When the example request creates a Message Batch on Claude Platform on AWS, the workspace appears in neither the URL nor the JSON body. The URL carries only the region and the path `/v1/messages/batches`, and the body holds only the `requests` array. The workspace ID, stored in `$ANTHROPIC_AWS_WORKSPACE_ID`, is passed as a header instead, written in curl as `-H "anthropic-workspace-id: $ANTHROPIC_AWS_WORKSPACE_ID"`. Google Cloud (Anthropic managed) handles this differently by putting its workspace ID in the URL path, while the AWS example relies on `anthropic-workspace-id`.